Checking only an agent's final label worries Bertrand, a QA engineer, since "at-risk" could be a lucky guess. He would like a known-good sequence of steps to compare against.

The account-intelligence breakout in Anthropic's Agent SDK workshop spells out the correct reasoning for its edge case, account A-2201. The agent looks at interaction history and finds the note that the executive sponsor is departing. It cross-references the churn-signals playbook, `kb-churn-signals`. It then weighs the leading indicator (sponsor departure, which predicts churn early) against the lagging one (usage, which is still strong). Finally it recommends a specific recovery play.

Bertrand can run `./workshop breakout account-intelligence` with the starting prompt and look for each link in the answer: the February 4 note, the playbook rule, the weighing of signals and concrete next steps.